**Just confirming: the port I pass when adding the Asana server to Claude Code has to line up with the redirect I registered in Asana, yes?**

Yes. In the setup that connects Claude Code to Asana's V2 MCP server, the port given in `--callback-port` must match the redirect URL registered in your Asana OAuth app. The Asana plugin's `/asana-setup` command uses 8080 in both places: the `claude mcp add` command includes `--callback-port 8080`, and the registered Redirect URL is:

```
http://localhost:8080/callback
```

Claude Code catches the OAuth callback on your own machine. An `invalid_redirect_uri` error during this setup points to a mismatch in the redirect or the port, so compare those two values if it appears.